**Finding out whether an agent's memory edit was discarded**

A successful tool call does not prove that a memory edit or deletion survived. In Claude Managed Agents self-hosted sandboxes, in beta, if the same memory changed in an `access: "read_write"` store since the last sync, the store's version replaces the agent's edit or restores the deleted file. No notice goes to the agent. To detect such a loss, look for a warning in the log of the worker, the process that syncs memory on your host; no other sign exists.